**Q: Someone told me Managed Agents can only search the web on Anthropic's own API, not on AWS. True?**

No. Claude's web search tool is available in Managed Agents on three platforms: the Claude API, Claude Platform on AWS, and Claude Models on Google Cloud (Anthropic managed). Those same three offer web search in the Messages API as well, and in both products it covers all models.

Watch the label on the Google Cloud option. The Anthropic-managed offering is the one with both APIs. Claude Models on Google Cloud (Google managed) lists web search for the Messages API, and only the basic `web_search_20250305` tool without dynamic filtering, the feature that lets Claude filter results with code before they reach its context window.